**Which headers does the Claude API's Delete a Message Batch endpoint take?**

*I'm writing a thin HTTP wrapper around the Claude API's batch endpoints and want my delete method to expose the right headers. Which ones does the delete call accept, and are any of them mandatory?*

Three headers are defined for `DELETE /v1/messages/batches/{message_batch_id}`, and each is marked optional:

- `anthropic-version` takes a string, for example `2026-10-21`.
- `anthropic-beta` takes an array of AnthropicBeta values.
- `anthropic-workspace-id` takes a string.

Your wrapper can therefore model all three as optional arguments, with `anthropic-beta` as the only list-valued one. Authentication is separate from this list: a request to `api.anthropic.com` can carry your API key as `Authorization: Bearer $ANTHROPIC_API_KEY`. Remember too that the call deletes only batches that have finished processing.